Lena debugs firmware flashing scripts and wants to watch each command finish in front of her. Claude Code keeps moving long jobs out of view.

She can set `CLAUDE_CODE_DISABLE_BACKGROUND_TASKS` to `1`. This environment variable strips the `run_in_background` parameter from the Bash, PowerShell and subagent tools, and it switches off the Ctrl+B shortcut along with background runs of forked skills. Claude Code also stops automatically backgrounding subagents, long MCP tool calls and shell commands that time out.

Two things are exempt: MCP tasks and the Monitor tool continue to run in the background. Background sessions need their own switch, `CLAUDE_CODE_DISABLE_AGENT_VIEW`. Lena puts both in `~/.claude/settings.json`:

```json
{
  "env": {
    "CLAUDE_CODE_DISABLE_BACKGROUND_TASKS": "1",
    "CLAUDE_CODE_DISABLE_AGENT_VIEW": "1"
  }
}
```